**Briefing: How the Zoom Plugin's Windows Meeting SDK Skill Is Laid Out**

The Zoom plugin is a partner-built Claude plugin for planning, building and debugging Zoom integrations, published in the GitHub repository anthropics/knowledge-work-plugins. Its skill `zoom-meeting-sdk-windows` covers the native C++ SDK that embeds Zoom meetings in Windows desktop applications.

**SDK version.** The skill records its documentation version as based on v6.7.2.26830 of the Zoom Windows Meeting SDK.

**Folders.** Below `meeting-sdk/windows/`, the documents are sorted into four folders by purpose.

| Folder | Purpose |
|---|---|
| `concepts/` | Core architectural patterns |
| `examples/` | Complete working code |
| `troubleshooting/` | Problem-solving guides |
| `references/` | Reference documentation |

`SKILL.md`, at the top of that directory, serves as the overview and the navigation guide.

**Meeting features in the examples folder.** Three of the example files deal with things that participants do or see in a meeting. `breakout-rooms.md` is a complete breakout room guide that describes 5 roles and shows how to create, manage and join rooms. `chat.md` covers sending and receiving chat messages, along with rich text, threading and file transfer. `captions-transcription.md` covers live transcription and closed captions, including multi-language translation.

**Files that share a name.** A file called `breakout-rooms.md` appears in two folders. The one in `examples/` is the complete guide with working code, and the one listed under `references/` describes breakout room features.